**A one-way switch to read-only**

One operation in Claude Managed Agents locks a session as read-only, and there is no way to undo it. A team finishing a project might apply it to sessions that are done, knowing the change is final. The session object includes `archived_at` for this state, an ISO 8601 timestamp that can be null. The operation is Archive, and from a shell it runs through the `ant` CLI as `ant beta:sessions archive --session-id "$SID"`, where `SID` holds the session ID.